**What Claude reads when it picks a tool**

A warehouse developer, Ines, named her function `do_lookup`, skipped the docstring, and explained everything in code comments. She can't see why Claude calls it with the wrong inputs.

Claude never sees an MCP tool's Python code. The MCP Python SDK builds a tool definition from the function: its name becomes the tool's name, the docstring becomes the description, and the type hints supply the types in the input schema, which lists the inputs Claude can send. Claude relies on those three parts to call the tool correctly, so Ines should write each one for Claude. A room booking tool in version 2 of the SDK shows the pattern:

```python
@mcp.tool(annotations=ToolAnnotations(read_only_hint=True))
async def find_available_rooms(
    day: date, hour: int, people: int = 1
) -> dict[str, Any]:
    """Find rooms that are available for one hour and seat enough people."""
```

Here `day` and `hour` are required, while `people` defaults to 1.